Listing hosts for a vaulted secret in Claude Managed Agents settles where a substituted request may be aimed. It says nothing about which part of that request carries the secret. An `environment_variable` credential with three entries in `networking.allowed_hosts` uses the same choice of request parts for all three. That choice is a separate, optional setting of the form `{header: bool, body: bool}`, placed beside `networking` in the credential's `auth` object and named `injection_location`. The two settings work independently of each other.